Running `kubectl get pods` after lunch, the developer of a tax-season document sorter sees that a customer's pod is gone. The agent had spent the morning organizing scanned receipts, and he fears the work went with it. His sandboxes come from `cma-sandboxes`, Anthropic's Helm chart for Claude Managed Agents (beta).

The stopped pod is expected. The chart routes every message in a session to that session's sandbox, and it stops the pod once the session has been idle for 30 minutes, the default of `sandbox.idleTimeout`. The `/workspace` volume outlives the pod and stays until the session ends. When the customer writes again, that message starts a pod on the same volume.

Receipts saved under `/workspace` are therefore still in place. The volume is kept only for the life of the session.